Arm 3 is the post-fix condition in the three-arm protocol, the eval experiment that validates a Claude API preserved-thinking migration. It runs the harness, the code that builds requests, after the fixes for its history edits are in place. As in Arm 2, `drop_block` is set, so `thinking` blocks that are still invalid get dropped instead of failing the request. It uses the same frozen inputs as the other arms and concerns models with preserved thinking, such as Claude Fable 5.1.